A logistics company has prototyped a shipment-exception agent in which two Claude models share the work. The demo scored better than one baseline run, and the manager wants to ship it.

One baseline is not enough evidence. On Claude Platform, a multimodel pairing deserves to be built only if it beats the single model's whole curve of score against spend, meaning the results across effort levels and not one chosen setting. A pairing that lands on that curve offers about what a change of effort would.

The team should test on its own shipment cases and include two comparisons. The first is the same model at lower effort. The second is the next model down running alone; Claude Sonnet 5.5, for example, sits one step below Claude Opus 5.5 in cost and capability. If either single-model setup matches the pairing's score for its spend, the pairing fails the test.